**Briefing: how the lbo-model skill treats the debt schedule**

*Subject.* The lbo-model skill in the model-builder plugin of Anthropic's financial-services GitHub repository sets checks for the debt or financing schedule of a Leveraged Buyout (LBO) model, where the model has one.

*What gets verified.* Beginning balances must tie to sources or to the prior period. Interest must be computed on the appropriate balance, which is typically the beginning balance. Paydowns have to respect both the cash available and the priority among tranches. Ending balances cannot be negative, and totals must add up the tranches correctly.

*Two related errors.* The skill's error list explains the interest and balance rules. A circular reference leaves the model unable to calculate, and using beginning balances for interest-type calculations resolves it. An impossible negative balance comes from paying or using more than is available, and MAX(0, ...) or MIN functions correct it.

*Connected sections.* Since opening debt can tie to sources, the Sources/Uses check matters here: the two sides must balance exactly, with the plug calculated as the balancing figure. The same exactness applies to Assets/Liabilities. A model with a balance sheet must show Assets = Liabilities + Equity, beginning balances equal to the previous period's ending balances, and a check row at zero.

*Working practice.* The skill directs Claude to fix any error that verification uncovers before moving to the next section. Claude is to ask when the template's structure is unclear and to confirm which the user prefers when their requirements and the template conflict. It is told never to deliver a completed model without having checked in at each section, on the reasoning that catching a wrong cell reference where it occurs is quicker than tracing it back from a broken IRR (internal rate of return).